A claude.ai project can exist and still be out of reach for labeling by API. Take an administrator who sends a correct project ID with `cost_code` set to `CC-2075` and gets a failure. The ID need not be wrong and the project need not be deleted: the project may be protected with trusted devices, or it may be one that claude.ai made for a feature of its own. In both cases the response is a `404` error, the same one a deleted project gives, from the project tag endpoints of the Admin API (beta, eligible Claude Enterprise organizations only).